**What format should I use to hand my Claude eval's test cases to a reviewer?**

Default to a markdown file. Start with a table listing `id`, `tags`, `expected` and the path of any attached file, then give each case its own section with the input text in a fenced block.

````markdown
| id | tags | expected | file |
|----|------|----------|------|
| 1 | billing | refund | |

## 1
```
I was charged twice this month.
```
````

Make each fence longer than any run of backticks in the case text. That default gives way to habit, though. If the reviewer already has a viewer, a notebook or a markdown convention for prompts and transcripts, put the inputs there, because the point is that they actually get read.